**My agent uses async tools on the Messages API and the conversation is getting long. How do I shorten it if the `compaction` parameter is rejected?**

That depends on whether `messages` hold a `compaction` block returned earlier by compaction on demand, the feature that the `compaction` parameter belongs to.

If there's no such block, use compaction at a token threshold. It's a `context_management` edit, and it works alongside async tools.

If such a block is present, the API refuses threshold compaction on that request. Your route back to the `compaction` parameter is to turn the async calls into ordinary calls: end each running call, give it one final result in place of its first result, and remove its late results from `messages`.